**We gave someone a custom spend cap for a project that's now finished. If I delete it, do they become unlimited?**

Deleting doesn't mean unlimited by itself. Once the per-user override is gone, the member falls back to any seat-tier, group, or organization default they inherit. In the Spend Limits API (Claude Enterprise organizations only), the removal call is `DELETE /v1/organizations/spend_limits/{spend_limit_id}`, made with an Enterprise Admin API key that has `write:spend_limits`. In the Python SDK:

```python
client = anthropic.Anthropic()

deleted_spend_limit = client.beta.organization.spend_limits.delete(
    "spl_01RsTuVwXyZaBcDeFgHiJk"
)

print(f"id: {deleted_spend_limit.id}")
```

Only per-user overrides can be removed this way; the endpoint cannot delete seat-tier, group, or organization-level rows. To see which limit applies afterward, read the member's row from `GET /v1/organizations/spend_limits/effective`.